**Choosing attendee or host for a Zoom Meeting SDK signature**

Two numbers distinguish the roles in a Zoom Meeting SDK signature: `1` stands for host and `0` stands for attendee. The choice between them is made by the application's own logic. According to the meeting-sdk skill of the partner-built Zoom plugin for Claude (GitHub repository anthropics/knowledge-work-plugins), the number goes in a conditionally required environment variable called `ZOOM_ROLE`. For a host, the `.env` line reads:

```
ZOOM_ROLE=1
```